Tomás, a data engineer at a regional bank, has Claude connected to LlamaIndex and is about to index a stack of PDFs. He realizes that a vector index also needs an embedding model, the model that turns text into vectors for similarity search, and he wants a pairing that has been shown working with Claude.

The Claude Cookbook recipe for LlamaIndex's `SubQuestionQueryEngine`, published March 1, 2024, pairs Claude Opus 5.5 with the Hugging Face model `BAAI/bge-base-en-v1.5`. In Python:

```python
from llama_index.embeddings.huggingface import HuggingFaceEmbedding
from llama_index.llms.anthropic import Anthropic

llm = Anthropic(model="claude-opus-5-5")
embed_model = HuggingFaceEmbedding(model_name="BAAI/bge-base-en-v1.5")
```

The recipe installs `llama-index-embeddings-huggingface` first. Note the differing argument names: `HuggingFaceEmbedding` takes `model_name`, while `Anthropic` takes `model`. Tomás then assigns the embedding object to `Settings.embed_model`.